Adversarial review is one of the online validation steps that Anthropic's Data Science and Data Engineering team uses with its Claude-based analytics agent. It is a Claude skill that aggressively challenges all the underlying assumptions on a potential final answer. In the June 3, 2026 article "How Anthropic enables self-service data analytics with Claude," team members reported that the skill increased accuracy by 6% within their eval set. The improvement came at a cost of 32% more tokens and 72% higher latency.